Darnell maintains the scheduling software for a home heating repair company. Some of its outbound voice calls will be direct API calls, meaning they go straight to the programming interface and skip the Vapi connector. A few will be recorded. He wonders whether the safeguards he read about for connector calls are addressed on this route too.

The Claude marketplace listing for the Vapi plugin covers his case through the plugin's skills. Calls through the Vapi connector need the user's approval and open by saying an AI assistant is calling on the user's behalf. The skills tell Claude to do the same for direct API calls. They also tell Claude to let people know when a call is recorded. For Darnell's direct API calls, then, the approval step and the opening disclosure come as instructions that the skills give Claude, alongside the instruction about recorded calls.